Sam's recipe-testing tool remembers stored notes by their location, such as `/tests/bread.md`. A colleague reorganized the folders, and now Sam's saved references point at names that no longer exist.

In the beta memory store API on Amazon Bedrock, the lasting reference is the memory's ID. A memory is a text document at a path inside a memory store, and it is retrieved, updated or deleted by passing its ID, which looks like `mem_...`. The ID stays the same when the path changes. Sam should therefore store each memory's `id` and treat `path` as a label that may be edited. An update, for example, addresses the memory by ID in the URL:

```
POST /anthropic/v1/memory_stores/{memory_store_id}/memories/{memory_id}
```

After a rename from `/tests/bread.md` to `/approved/bread.md`, the same `memory_id` still reaches the same document.